**Labelling maintenance data as export-sourced**

A repair recorded after the most recent export is missing from the investigation timeline entirely. That freshness limit is the thing that changes when Limble is not included or no other CMMS (maintenance system) connector is live. Claude is therefore told to mark maintenance as export-sourced in the evidence appendix, so that it is not taken for live data. The loss is otherwise rated minor: the scheduled export that carries the other data carries maintenance history too, and the maintenance-correlation check needs no change. Anthropic's Claude for Manufacturing plugin specifies this in `inspection-to-capa`.